**Our group data comes as a list of objects, not a flat list of names. Can the Claude apps gateway pick groups out of that?**

Yes, as of Claude Code 2.1.331. The release gave the Claude apps gateway a new setting, `oidc.groups_jsonpath`, which reads groups from the entries that match within a list of objects. You describe which entries match with JSONPath, the query language defined in RFC 9535.

Expect limits on the syntax. The gateway accepts only a small subset of JSONPath, so an expression that is valid under the full RFC 9535 standard is not guaranteed to work in `oidc.groups_jsonpath`.